**We want a company copy of our Claude Enterprise data before we leave. Can any admin request it and grab the file next week?**

No on both counts. Only the Primary Owner of the Claude Enterprise organization can run an organization export, and the file needs downloading right away. The link expires after 24 hours, and it may work only once.

When you're moving to Claude Desktop on 3P, the desktop app on a third-party cloud provider, have the Primary Owner run this export during user preparation. The file is for your records. Users move their own chats and projects separately, each by running an import on their own computer.